A database table at a school-bus routing company holds the repository names that Claude may edit from Slack, and a job pushes the table out on request. Since the table was filled, `acme/maps` was renamed, and another group created a fresh repository called `acme/maps`.

Pushing the table unchanged is risky. The names go into a Claude Tag Bundle, which gives Claude GitHub access wherever it is attached in Slack, and a renamed repository's former name can grant access to another repository that took the name. The stale row could open the new group's code to Claude.

With the Claude Tag API (beta, Claude Enterprise organizations only), refresh the stored names from a new read before updating. In the Python SDK:

```python
import anthropic

client = anthropic.Anthropic()

result = client.beta.organization.claude_tag.bundles.repositories.retrieve(
    "capp_011CZkZjLP1cWxj5EtMmdgbq"
)
```

Correct the table against `result.repositories` and `result.read_only_repositories`, and only then send the update.